**Calling List Users with curl**

List Users, the beta Claude API endpoint `GET /v1/organizations/users`, can be called from the command line with curl to list an organization's members. The API key goes in the `Authorization` header as a bearer token, read here from the `ANTHROPIC_API_KEY` environment variable. The `anthropic-version` header is optional for this endpoint; this call sets it to `2026-10-21`.

```bash
curl https://api.anthropic.com/v1/organizations/users \
    -H 'anthropic-version: 2026-10-21' \
    -H "Authorization: Bearer $ANTHROPIC_API_KEY"
```